# Letting members stop approving the same connector action on every task

Priya owns the Claude Team plan at a recruiting agency whose members still see Chat and Cowork as separate options. Her recruiters complain that each new Cowork task asks them again before a connected tool may update a record, and they want to approve once and move on.

The control she needs is **Allow "Always allow" for connector tools**, found in **Organization settings > Capabilities**. On Team and Enterprise plans, it decides whether members can skip per-task approval for connector tools that can make changes. The setting is off by default, which explains why the recruiters see the prompt in every task even though nobody changed anything. If Priya turns it on, members can skip that per-task approval. If she leaves it off, they keep approving those tools task by task.